# Rejected and Accepted Worksheet Wording in `k12-lesson-differentiation`

The `k12-lesson-differentiation` skill, in Anthropic's `anthropics/k12-teacher-skills` repository, turns an existing lesson into below-, at- and above-level versions. Its output contract, the file of content rules that the skill loads before making any document, names phrasings that Claude must avoid on student pages and says what takes their place. The table compares four of them.

| Situation | Rejected | Accepted |
|---|---|---|
| Naming tasks on a below-tier document | "Task 1 (Scaffolded) / Task 2 (Guided) / Task 3 (Independent)" | Numbered tasks with no scaffold-level labels |
| Offering a support on a below-tier document | "Use this if you need it" or "Here is a sentence starter" | The support printed as part of the task layout |
| Introducing sentence supports at the top of a below-tier document | "Use these if you get stuck." | "You can use these sentence supports:" |
| Directing students to a part of the page | "the box on the right" | "the Evidence column" |

The first three rows concern how a below-tier student is addressed. According to the contract, labels such as "(Scaffolded)" let a student know that they hold the easier version, and phrases such as "Use this if you need it" name the support as a crutch. The accepted introduction for sentence supports is universal, so it does not depend on the student getting stuck.

The last row comes from the contract's accessibility rule and has a different purpose. Meaning may never rest on position alone, so a direction identifies a page element by its name and not by where it sits.